**Custom tools in Claude Managed Agents**

Custom tools in Claude Managed Agents (beta) run in your application, not in the sandbox. Your code limits them. The tool's permission policy limits them too, on the condition that your code acts on each call's outcome. This differs from `bash` and the file tools, which run in the sandbox and are limited by environment networking, the tool set, and permission policies.